SEP-2133 is the Model Context Protocol (MCP) proposal, created 2025-01-21, that defined extensions as optional additions to the core specification. On versioning it gives a recommendation and stops there: extensions SHOULD be versioned, but the proposal does not lay down an exact approach for doing so. Because SEP-2133 is preserved as a Final historical record, the current MCP specification is the place to check for authoritative requirements.